Rafael heads a design department and was recently allowed to run reports on its Claude usage. Planning a workshop, he looks for the names behind some useful working patterns so he can invite speakers, but his report shows no names or email addresses.

This is the default behavior of smart reports in Claude Enterprise. A delegate, meaning a non-admin who runs reports for assigned groups, departments, or cost centers, can see individual users' names or emails only if the organization's **Allow attribution to individual users** setting is on. That setting is off by default. The attributed view, which shows user emails and session IDs, appears only when it is on.

Smart reports are meant for understanding adoption and planning investment in Claude. They aren't designed for evaluating individual performance or making employment decisions and should not be used for those purposes.